Whole-task time, quality and cost are the measures that count when a Claude API agent delegates pieces of work to separate requests. How quickly or cheaply one delegated request runs in isolation doesn't settle the question. Pick settings that fit what each piece requires, independently of what the main agent uses, then test the complete task. This is the method for choosing subagent model and effort.